One month after a Zoom meeting ends is the stated limit for retrieving its participant report, while reports on meetings and webinars remain available for 12 months. By those figures, a meeting held six months ago would still have a meeting report but no longer a participant report. Both periods are given by the Zoom plugin for Claude, under the heading "Data Retention Notes" in its Usage Reporting & Analytics guide.